Tomás, a contractor reviewing a chat server, expects a long list of exploitable flaws from the second stage of his analysis and wonders why the output concentrates on mapping code paths. He is running the attack-surface-analysis skill of the Claude Security plugin for Claude Code, and stage 2, the Early Reachability Audit, is not a bug-hunting stage. Its goal is to map sensitive or complex code that is reachable before authentication, without victim interaction, or before the protocol state transition that should gate it. Individual vulnerabilities found along the way are a byproduct, not the goal.

He also asks whether the stage will go online to look up the chat protocol's documentation. It is instructed not to. The wording is: "Never reach out to the internet for any reason."